**Q: Adding a custom model ID to self-hosted Managed Agents. Is `fast_supported` mandatory? What about `inference_geo_supported`?**

On a self-hosted Claude Managed Agents server, both are fields of an entry in `models.settings`, the file-only setting that changes or extends the built-in model catalog.

`fast_supported` declares whether the model accepts `speed: "fast"`. You must supply it for a model that you add, with one exception: it can be left out when the new ID is a known model's ID followed by a hyphen and more text. An ID that doesn't follow that pattern needs the field.

`inference_geo_supported` declares whether the model accepts `inference_geo`. For a model already in the catalog, omitting either field keeps its built-in value.